**Can Claude Tag reach a self-hosted GitHub inside a private network?**

*Q: New to all this. We run our own GitHub server, and it's only reachable from inside the company network. Can Claude Tag work with the repos on it?*

Not while the server has no public address. Claude Tag supports GitHub Enterprise Server (GHES), the edition of GitHub that runs on your own instance, when that instance is reachable from the public internet. A GHES host that sits on a private network without a public address can't be connected. Before you start any setup work, check whether your instance is reachable from the public internet, because the connection depends on it.